`--lock-file <path>` makes `ant apply` use the lockfile you specify instead of searching upward from the current directory. A lockfile records the Claude API resources created from your files along with their organization and workspace. Keep one for each organization or workspace, since `ant apply` refuses a lockfile whose organization or workspace doesn't match your credentials.

```bash
ant apply --lock-file <path>
```